An operations coordinator files the research team's output in a shared folder and needs to know what should arrive after each company's quarterly results and what it will be called. The summary template in the earnings-analysis skill, part of Anthropic's anthropics/financial-services repository, lists the deliverables:

```
Deliverables:
✓ 8-12 page earnings update report (DOCX)
✓ 8-12 embedded charts
✓ Updated estimates with old/new comparison
✓ Complete sources section with clickable hyperlinks
✓ [Optional: Updated XLS financial model]

File: [Company]_Q[X]_[Year]_Earnings_Update.docx
```

The main item is a Word document of 8-12 pages with 8-12 embedded charts. The package also includes estimates compared old against new and a complete sources section with clickable links. The XLS financial model is optional, so its absence does not mean the package is incomplete. The file name carries the company, quarter and year.